A slug is the short name of a matter in the matter-workspace skill of the employment-legal plugin (Anthropic's claude-for-legal repository). Slugs are lowercase with hyphens, as in `acme-msa-2026`, `zenith-renewal` or `vendor-xyz-nda`. On `new <slug>`, the skill tells Claude to check that the slug is not already present in `matters/<slug>/` or `matters/_archived/<slug>/`, and to ask the user for a different one if it is reused. Should the same slug exist among both archived and active matters, the archived one is preserved under `_archived/<slug>/`.